**Replacing a timer with a signal**

Hamish, who automates reports for a brewery, sends Claude two messages from a TypeScript prompt generator and sleeps ten seconds between them, hoping that the first answer has finished.

With streaming input in the TypeScript Claude Agent SDK, the result message marks the end of a response, so no guess is needed. The generator awaits a promise, and the `for await` loop over `query()` resolves it when the result message arrives:

```typescript
let firstResponseDone!: () => void;
const firstResponseFinished = new Promise<void>((resolve) => {
  firstResponseDone = resolve;
});

async function* messages(): AsyncGenerator<SDKUserMessage> {
  yield firstMessage;
  await firstResponseFinished;
  yield secondMessage;
}

for await (const message of query({ prompt: messages() })) {
  if (message.type === "result") {
    firstResponseDone();
  }
}
```

`firstMessage` and `secondMessage` are his own `SDKUserMessage` objects. The second is held until the first response is complete, so Claude answers each message in its own response.